**Getting a freshly rendered system prompt while editing prompt text in Claude Code**

To keep the prompt cache stable, Claude Code 2.1.267, released September 9, 2026, made subagents and sessions launched with `--system-prompt` or `--append-system-prompt` record their system prompt and tool definitions a single time. Someone who is iterating on prompt wording may want the reverse: a system prompt rendered anew for each request, with the conversation's recorded copy left unused. The same version supplied a flag for that purpose, `--system-prompt-snapshot off`:

```bash
claude --system-prompt-snapshot off
```